**Get Session Thread (Claude API, beta sessions API)**

Get Session Thread is the endpoint in the Claude API's beta sessions API that retrieves a single thread of a session. Its method is GET, and its path carries two placeholders:

```http
GET /v1/sessions/{session_id}/threads/{thread_id}
```

`{session_id}` identifies the session, and `{thread_id}` identifies the thread under that session. The path ends at the thread ID, with no suffix such as `/archive`, `/events` or `/stream`; those suffixes belong to separate thread endpoints.